Anthropic's 3-statement-model skill, published in anthropics/financial-services, names five common formula issues for Claude to watch for in a financial model template. Mixed absolute/relative references give incorrect results when copied across periods. Broken links to external files or deleted ranges cause #REF! errors. Division by zero in early periods, before revenue ramps, causes #DIV/0! errors. Formulas can be inconsistent across projection columns, and Ctrl+\ finds the differences. Circular reference warnings can also appear, though they may be intentional for interest calculations.